**Briefing: Phone Setup and Simulations Through the Synthflow Connector**

**What it is.** The Claude marketplace lists a connector for Synthflow, a service on which AI voice agents are built and operated. Those agents both place and answer phone calls. The listing's tagline reads "Build and manage AI voice agents from chat."

**What it covers.** By the listing's account, the connector puts the user's Synthflow workspace inside their AI assistant. The user can then run agent simulations, review calls and analytics, organize contacts, phone numbers and knowledge bases, manage agent actions, and create and configure the voice agents themselves. This briefing looks at the tools behind two of those capabilities.

**Phone numbers, phone books and contacts.** Phone numbers are handled by a pair of tools, `attach_phone_numbers_to_agent_pooling` and `detach_phone_number_from_agent_pooling`. Phone books also have a pair, `create_phone_book` and `delete_phone_book`. For contacts there is `create_contact`.

**Agent simulations.** The simulation tools deal with two objects, a case and a suite. A case is made with `create_simulation_case` and removed with `delete_simulation_case`. A suite is made with `create_simulation_suite` and removed with `delete_simulation_suite`. The fifth tool, `execute_simulation_suite`, is the one that runs a simulation suite, and its name refers to the suite rather than to the case.

**Count.** The two groups named here hold five tools each. Three of the ten begin with `delete`: one for phone books, one for simulation cases and one for simulation suites.